On Monday morning, a finance analyst at a pet supplies company is asked how much the firm paid for advertising on Amazon and Walmart, and what that money brought back in sales. He needs cost and return figures for both retailers before a budget meeting.

The Adspirer Retail Ads plugin for Claude fits this request. According to its listing in the Claude plugin marketplace, it reports on four measures for Amazon Ads and Walmart Connect retail media: ACoS, ROAS, spend and attributed sales. ACoS is advertising cost of sales, ROAS is return on ad spend, spend is the money paid for ads, and attributed sales are the sales credited to those ads.

Spend and attributed sales answer the analyst's two direct questions, while ACoS and ROAS relate cost to return. The plugin runs from Claude through Adspirer's hosted Retail Ads MCP (Model Context Protocol) server.